**What topics does the Claude Fable 5.2 prompting page cover? I want to know before I assign it to my team.**

"Prompting Claude Fable 5.2" applies to both Claude Fable 5.2 and Claude Mythos 5.2, and it gives prompt text and advice on these topics:

- effort
- early stopping
- approvals
- code ownership
- progress updates
- subagents
- built-up caution
- instructions and harnesses written for earlier models
- reports and refusals

The page also says in which order to apply its advice. If your team is carrying over prompts or an agent harness from an older Claude model, point them to the part on instructions and harnesses written for earlier models. The address is `https://platform.claude.com/docs/en/build-with-claude/prompt-engineering/prompting-claude-fable-5-2.md`.